**What does "context hydration" mean for Claude, and where do the refreshers go if not in the assistant's mouth?**

Context hydration means periodically refreshing or injecting context so that Claude stays on track and consistent in its role. Developers used to do this with prefilled assistant text, but Claude 4.6 and later models and Claude Mythos Preview return a 400 error when the last assistant turn is prefilled. For a very long conversation, place those same reminders in the user turn. If the hydration belongs to a more complex agentic system, consider two other routes. One is tools that contain the context, which you expose or encourage Claude to use according to a heuristic such as the number of turns. The other is adding the context during context compaction.